After folding a billing subagent into a skill, Tomás sees the main agent sometimes pick the wrong tool. The wording of a tool description looks like the culprit, and he would rather improve it against measured results than rewrite it by feel.

The single-agent-loop skill in Anthropic's single-agent-loop-kit repository points to `/claude-api hillclimb` for this. As the skill describes it, the command tunes a prompt, a skill or a tool description against an eval, meaning a scored set of tasks. Tomás's tool description is one of those three targets.

Tuning depends on having an eval first, which the skill's baseline step establishes. The skill also warns that any edit to the main agent's prompt or tool list reaches every task and can change how unrelated tasks are routed, so such edits should stay as small as the change allows.